Not every model in a parameter sweep has a low, medium and high effort line to draw. As of early 2026, `claude-haiku-4-5` has no effort parameter, so Anthropic's eval-audit-and-sweep skill shows Haiku as separate points, one for thinking off and one for thinking on, each listed in the legend. Where a model's whole effort line is present, its "no thinking, no effort" baseline is treated as redundant and removed. The skill plots trial averages and adds error bars only at the user's request.